A support team whose ticketing system, wiki, issue tracker and CRM are not connected to Claude supplies the context by hand. In that situation the user is asked to provide context manually and is offered frameworks and templates to complete with the team's own data. This is how the README of the Customer Support plugin, in Anthropic's knowledge-work-plugins repository on GitHub, describes its behavior when the support platform, knowledge base, project tracker and CRM connections are absent.